Tomasz is a graduate student who pays for a Claude Pro subscription and wants Claude to reply when labmates mention it on their research code repository. He has no API key and would rather use the plan he already has.

The Claude Code GitHub Action, the workflow integration that runs Claude Code on GitHub, accepts a subscription credential in a secret named `CLAUDE_CODE_OAUTH_TOKEN`. This OAuth token authenticates with a Claude subscription and is available on the Pro, Max, Ultra, Team, and Enterprise plans, so Tomasz's Pro plan qualifies.

He generates the token on his own machine:

```bash
claude setup-token
```

Next he saves the resulting token as the repository secret `CLAUDE_CODE_OAUTH_TOKEN`. The token is tied to the subscription of whoever ran `claude setup-token`, which here is Tomasz, so it is a poor choice for a secret shared across many repositories.